Names, email addresses, profile pictures and device names of Claude Enterprise users are encrypted with Anthropic's key, whether or not the organization has its own. Two instruction settings get the same handling: **Instructions for Claude** in Personal preferences and **Global instructions** in Cowork, each set on the account and shared by all of that user's organizations. None of this data is covered by customer-managed encryption keys (CMEK).